The field classification guide of the instrument-data-to-allotrope skill (Bio-Research plugin) spreads timestamps across several Allotrope Simple Model (ASM) locations, depending on what each one marks. Measurement time is stored as `measurement-time` in `measurement-document`. Run start time and run end time both go in `analysis-sequence-document`, as `analysis-sequence-start-time` and `analysis-sequence-end-time`. Data export time goes in `data-system-document`, where the guide lists it as a custom field.